`allowedDomains` and `deniedDomains` are the two domain lists in the Python Agent SDK's `SandboxNetworkConfig`, the `network` part of the sandbox settings. Each is a `list[str]` that defaults to `[]`. Sandboxed processes can access names in `allowedDomains` without approval and cannot access names in `deniedDomains`. The deny list takes precedence over the allow list. Enforcement relies on the requested hostname, and TLS traffic isn't inspected by default, so domain fronting can potentially get around the allowlist.

```python
sandbox_settings = {
    "enabled": True,
    "network": {
        "allowedDomains": ["example.com"],
        "deniedDomains": ["example.org"],
    },
}
```